"Let regional managers tick a box to give trainers an extra permission." A gym chain's product owner wants that in the internal admin panel, and the developer assumes that the key already editing Claude Enterprise groups can do it.

It cannot. A custom role, a named set of permissions in a Claude Enterprise organization, is read-only through the Admin API. The `write:rbac_groups` scope covers groups and their members, not roles, which are managed in claude.ai organization settings. The panel can still show what a role grants, using the `read:members` scope and the Python SDK:

```python
client = anthropic.Anthropic()

permissions = client.beta.organization.rbac_roles.permissions.list(
    "rbac_role_01CdEfGhIjKlMnOpQrStUv", limit=20
)

for permission in permissions:
    print(permission.action)
```

The tick box becomes a read-only list, with a link to https://claude.ai/admin-settings for the actual edit.